**Why does Claude Managed Agents want an agent ID from me? I haven't made anything yet and just want to run a task.**

A session has no meaning without an agent, so the agent comes first. The agent is a reusable, versioned object that holds `name`, `model`, `system` and `tools`. The session is one stateful interaction that points at that agent by ID and runs in an environment, the template for the container where tools execute. In the TypeScript SDK's beta namespace:

```ts
const agent = await client.beta.agents.create({
  name: "Refactoring Helper",
  model: "claude-opus-5-6",
  system: "You refactor code in small steps.",
  tools: [{
    type: "agent_toolset_20260401",
    default_config: { permission_policy: { type: "auto" } },
  }],
});

const session = await client.beta.sessions.create({
  agent: agent.id,
  environment_id: environmentId,
});
```

The agent persists, so later sessions can reference the same ID.